**Annotated configuration: an AppRole block for HashiCorp Vault, line by line**

This `secret_store` block connects a self-hosted Claude Managed Agents server to HashiCorp Vault, where it keeps the secrets of vault credentials.

```yaml
secret_store:
  type: hashicorp_vault
  address: https://vault.internal:8200
  prefix: cma-server/prod/
  approle:
    role_id: <role-id>
    secret_id_file: /run/vault/secret-id
  #kubernetes: { role: cma-server }
  #token_file: /run/vault/token
```

**`address` and `prefix`** say which Vault to use and under which reserved name prefix to write. Access comes from the archive's `iam/hashicorp-vault-policy.hcl`: replace its placeholders, then attach the policy to the identity that the server runs as.

**`role_id`** is the half of the AppRole login that is written in the settings.

**`secret_id_file`** is a path, and the server reads the secret ID from it. With the server Helm chart the path is determined by a mount. Put the secret ID in a Secret in the server's namespace and name that Secret in `server.extensionFiles.secretName`. Each key becomes a file under `/run/cma-server/extension-files/`, so the key `secret-id` gives `secret_id_file: /run/cma-server/extension-files/secret-id`.

**The two commented lines** are alternatives to `approle`. Exactly one login method may be set, so uncommenting either line means removing the `approle` lines.

**`#kubernetes`** applies only to a Kubernetes install of your own in which the server pod has a service account token. The Helm chart provides no such token to the server's pods, so this line stays commented out there.

**`#token_file`** is for any other Vault login method. Run Vault Agent beside the server and have it write its token to that path.

Left as shown, the block uses `approle`, the method for Docker Compose, a host, or the Helm chart.